Thirty minutes of call prep shrinking to two, where the time had gone to CRM notes, email threads and call recordings, is one of Anthropic's examples of speed. Another is a first-pass contract review finishing the same afternoon instead of holding up a deal for a week. Anthropic's deployment guide makes both claims for Claude Cowork and lists speed as the first of four sources of value for business leaders, followed by quality, scale and capacity for work nobody was doing.